**The compliance-tracking skill in the Operations plugin only lists SOC 2, ISO 27001 and GDPR as frameworks, right?**

No, it lists five. Those three are the frameworks named among the skill's trigger phrases, but its table of common frameworks adds HIPAA and PCI DSS. The full set in the skill, part of Anthropic's anthropics/knowledge-work-plugins repository, is SOC 2, ISO 27001, GDPR, HIPAA and PCI DSS. Each row pairs a framework with a focus: service organizations for SOC 2, information security for ISO 27001, EU data privacy for GDPR, US healthcare data for HIPAA and payment card data for PCI DSS.